Some PHP applications have to code their own retry when Claude refuses a request and a second model should try it. The Anthropic PHP SDK automates this with `RefusalFallbackMiddleware`, but only for calls made through `->beta->messages`. Through at least version 1.22.0, `->beta` is missing from two clients, which therefore need the manual approach: Amazon Bedrock's `MantleClient` and Microsoft Foundry's `Foundry\Client`.